**Timing the CA check once setup has passed**

Did setup add a certificate authority (CA) to your Claude Enterprise MCP tunnel, or will the procedure you came from serve a new certificate? If so, check the tunnel's CAs after that certificate is being served; if not, check them now. Other work also follows a pass: resume the interrupted install or procedure, remove any `tunnel-setup` Secret on Helm, and ask an Owner or Primary Owner to revoke the install's unrevoked tokens under **Setup tokens**. For research preview tunnels, release 3.0.0 is the minimum. The revocation, deletion and check form the step titled "Revoke the token".